A podcast-notes service has begun building its own dashboard because studios keep asking how close they are to their monthly cap. One studio also reports that the cost figures look hours out of date.

Customers connected through Linked billing, a Claude Platform OAuth beta feature, have a Linked platforms page in the Claude Console at `https://platform.claude.com/keys/linked-platforms`. Members of the studio's Claude organization who hold the Admin or Billing role can open it.

The page carries two kinds of figures with different delays. The app's spend this month, measured against the cap, appears within about a minute. The app's cost and usage this month refresh every few hours. A studio checking right after a batch of episodes should read the spend against the cap, since the cost and usage figures may not include those requests yet.